**Suppose an owner allows a scan-failed plugin version today, and later it stops being allowed. What do members see at each stage?**

While the Claude Enterprise Plugins API reports the allowed scan as `warn`, the ordinary `warn` rules hold: members can be served that version, and you can make it the served version. When the version stops being allowed, the API reports the verdict of its newest completed scan. If that version is the served one and its scan now reads `fail` or `unknown`, the plugin is withheld from members, and an earlier version is not served in its place.

Allowing is done in claude.ai. On a version whose scan already reads `warn`, it leaves `content_scan` unchanged.